**A dropdown with the right three choices**

An intern is adding a form to a developer tool built on the TypeScript Agent SDK. One control lets a person pick the level a configuration belongs to. He typed it as a free string and filled the menu with guesses such as "global" and "workspace".

The SDK has a type for configuration scope, `ConfigScope`, and it is one of exactly three strings: `"local"`, `"user"` or `"project"`.

```typescript
type ConfigScope = "local" | "user" | "project";

const choices: ConfigScope[] = ["local", "user", "project"];
```

With the menu typed this way, the compiler rejects his invented values. `ConfigScope` should not be reused for the `source` field of `McpServerProvenance`, which says where an MCP server's definition came from. That field is an open set of strings that also includes values such as `sdk`, `plugin`, `dynamic` and `managed`.